**MCP connector server names on Claude Opus 5.6**

The MCP connector is stricter about server names on Claude Opus 5.6 than on Claude Opus 5.5: some names that the older model accepts return a 400 error. The name `localhost:8080`, for example, fails because it contains a colon. Short names made of ASCII letters, digits, hyphens, and underscores need no change. Test any other name, and rename the server if the API rejects it.